Your Messages API request declares `web_search_20260209`, and the reply is a 400 error telling you to change a tool setting. This happens when the chosen Claude model has no programmatic tool calling support, and it applies to later web search versions as well. The fix is to make Claude call search directly, without dynamic filtering (the code step that trims results), by adding `allowed_callers`:

```json
{
  "type": "web_search_20260209",
  "name": "web_search",
  "allowed_callers": ["direct"]
}
```